**Q: If I show our Claude for Manufacturing setup summary to a teammate, will they see our labor rate?**

They won't see a confirmed one. The config profile contract in the Claude for Manufacturing plugin's `onboarding` skill says the setup summary and the config profile page show commercial rates by state, never by value. A teammate would read lines such as "Labor rate: confirmed, given by Pat Doyle on 2026-10-02", "Burden rate: set in environment" or "Downtime cost per hour: not set". A confirmed rate shows who gave it and when, and the number stays hidden.

The one exception is a placeholder, a stand-in rate recorded when the person answering didn't know the real figure. A placeholder may show its value there, because it is not the plant's real number.